**Q: We're planning a launch date around our Claude login. How many days does approval take, and does every app have to go through it?**

There is no set review time, so you have no fixed number of days to plan around. Anthropic reviews an app that uses Sign in with Claude, which is in beta, before everyone can use it.

Some apps are exempt. You can skip both domain verification and review if either of these applies:

- Your organization has invoiced billing.
- The app is limited to your own organization.

An internal tool restricted to your organization therefore qualifies. If neither condition fits, verify your app's domain, publish the app for review, and leave room in your schedule.